CrossBeam is an AI permit review system, meaning software that uses AI to review permits. According to a Code with Claude session description on claude.com, the person behind it is a personal injury lawyer who had zero coding background. The description says that this lawyer won the Claude Code Global hackathon and afterwards took CrossBeam to production city pilots. In that account the hackathon win came first and the city pilots followed.